Prefills control the opening of a Claude Messages API response. The developer writes the first words in an `assistant` message placed last in `messages`, and Claude continues from them, which can impose a fixed starting format or skip a preamble. Support is limited to Claude 4.5 and earlier models that aren't retired on the platform being used; other models return a 400 error. Since the response holds just the continuation, the application concatenates the prefill and the response's `text` value to get the whole text.